**How to play and convert a Zoom Video SDK PCM recording**

These steps apply to a file such as `audio.pcm` captured from the Zoom Video SDK for Windows, using the commands given in the Raw Audio Capture example of the Zoom plugin in Anthropic's knowledge-work-plugins repository.

1. **Know the format.** According to the example, the SDK's raw audio is PCM, which is uncompressed, sampled at 32000 Hz, with 16-bit signed samples in little-endian byte order. It has either one channel (mono) or two (stereo). The example also says that the audio arrives in callbacks whose buffer size varies but is typically 640-1280 bytes, which it gives as 20-40 ms of audio.

2. **Listen to a mono file with FFplay.**

```cmd
ffplay -f s16le -ar 32000 -ac 1 audio.pcm
```

3. **Convert a mono file to WAV with FFmpeg.**

```cmd
ffmpeg -f s16le -ar 32000 -ac 1 -i audio.pcm output.wav
```

Both commands spell out the format with the same three flags. `-f s16le` declares signed 16-bit little-endian PCM, `-ar 32000` sets the sample rate to 32000 Hz, and `-ac 1` means mono. For a stereo capture, use `-ac 2` instead. In the conversion command, `-i audio.pcm` names the input and `output.wav` is the file that FFmpeg writes. A common mistake that the example warns about is assuming 44100 Hz, when the correct rate to pass is 32000.